**Matching a token to an MCP server in Claude Managed Agents**

For an agent to call a Model Context Protocol (MCP) server on a user's behalf, something must record which token goes with which server. Claude Managed Agents stores the server's URL and its token together as one object and places that object inside the user's vault, the container registered once per end user. The URL-and-token pair is called a credential.